Two prerequisites apply to `/claude-api managed-agents-secure`, the security check for Claude Managed Agents (beta) in the `claude-api` skill bundled with Claude Code. It reads the agent with the `ant` CLI, so that CLI must already be set up for the agent's workspace, as the CLI quickstart shows. It also needs a current version of Claude Code, which you get by upgrading:

```bash
claude update
```